**`'cloud_credential_error'` (TypeScript Agent SDK)**

`'cloud_credential_error'` is a value of `SDKAssistantMessageError`, the type of the `error` field on a TypeScript Agent SDK assistant message. It means that Claude Code couldn't obtain usable AWS, Google Cloud or Azure credentials on the machine it runs on. The value requires TypeScript Agent SDK v0.3.267 or later, the release that bundles Claude Code v2.1.267. Azure has a higher minimum: there the value requires Claude Code v2.1.317 or later.

```typescript
if (message.type === "assistant" && message.error === "cloud_credential_error") {
  console.log("No usable cloud credentials on this machine");
}
```